Side panel and full screen are display options for an MCP App, the interactive UI that an MCP server renders in a Claude conversation. The side panel places the app beside the conversation, and full screen is the alternative. Both serve an app that needs more room than the conversation gives it. The side panel isn't available in every organization, so a developer should check the organization's access before building on it.